**`active_sessions` and `capacity` gauges on Claude Code self-hosted runners**

`claude_code_self_hosted_runner_active_sessions` and `claude_code_self_hosted_runner_capacity` are Prometheus gauges exported by the runners in a Claude Code self-hosted environment, a public beta on Team and Enterprise plans. Summing each one and comparing the first total against the second measures utilization:

```text
sum(claude_code_self_hosted_runner_active_sessions)
sum(claude_code_self_hosted_runner_capacity)
```

Both gauges are valid at every scrape regardless of how long a runner lives, so they suit short-lived runners as well as long-lived ones.